**Q: A grader failed in my Claude Code plugin eval and the terminal summary doesn't tell me enough. Where can I see why?**

Open the report that `claude plugin eval` produces, using the `Published:` URL or, if there isn't one, the `Report:` path printed under the summary table. For every run, the report lists each grader's verdict together with its explanation, so you can see which pass/fail check failed in which run. Graders of type `llm`, which rely on a judge model, come with more detail: the report includes the judge's votes and the excerpt that the judge evaluated. The terminal's `NOTES` column is narrower, showing only the highest-weight failing grader's explanation, or the run's error, from the runs with the plugin loaded.